When new threads in one Slack channel should start on a different model than the workspace or organization default, a Claude Tag channel manager can arrange it without an Owner. On the Enterprise plan, that delegated role covers setup for assigned channels. The manager picks only among models that the organization has allowed, and leaving the channel on the workspace or organization default is done with **Inherit**. The control for this choice is the **Default model** setting on the channel's Configure page.